# Claude Cowork Across Desktop, Web, and Mobile

Claude Cowork is the way Claude takes on tasks that involve running code or working with files, and it is not tied to one device. A person can begin a task on a phone and finish it at a desk, because conversations and files are saved to their Claude account. The same work is reachable from a browser, from Claude Desktop, and from the mobile app.

Cowork comes with the Pro, Max, Ultra, Team, and Enterprise plans. The message box shows which interface a person has. If it offers no separate **Chat** and **Cowork** options, the two are combined, and the cross-device behavior applies to every conversation.

Cowork can be opened in these places:

- Claude Desktop for macOS, Windows, and Linux (beta)
- the web, at claude.ai
- the Claude app for iOS or Android
- the Claude in Chrome side panel, opened by clicking the Claude icon in the toolbar; on Enterprise plans, an owner has to enable both Claude in Chrome and Cowork in the cloud first

For tasks that run in the cloud, desktop, web, and mobile share a common set of features. Each of them can start, steer, and review tasks, resume a conversation begun on another device, and preview the files Claude creates. Connectors, skills and plugins, scheduled tasks, and projects also work on all three.

One kind of task falls outside this. A task that stayed on the user's computer displays a banner saying that it runs only there, and work on it continues in Claude Desktop.